The split chosen for an eval hill-climb on a Claude-powered app determines how the final result is reported. With no train/test split, the report gives the delta between baseline and winner over the whole set of cases and labels it **directional**. With the optional three-way split, a test slice is held back during the loop and is run once the loop has ended, on the baseline and the winning version only.